A freelance wedding photographer bills couples by sending them a link to pay, and at the end of the season she wants to check on those links and look back over her payouts. Her account is with Razorpay.

The Razorpay plugin for Claude has a pair of tools for each of these needs. For payment links, it lists `fetch_payment_link` and `fetch_all_payment_links`. For payouts, it lists `fetch_payout_with_id` and `fetch_all_payouts`. The two singular names follow different patterns: the payout tool ends in `_with_id`, while the payment link tool has no such ending.

The plugin's listing in the Claude marketplace describes the matching abilities as monitoring payment links and reviewing payout history, both reached from within Claude. The photographer can ask about her links first and her payouts next, in one conversation.